**My team reaches Claude through Google Cloud, the Anthropic-managed option. How does the request to acknowledge a self-hosted work item look there, and which credential does it use?**

On Google Cloud (Anthropic managed), the beta Acknowledge Work call goes to `claude.googleapis.com`, with your project and workspace in the path. It authenticates with a bearer access token printed by `gcloud`:

```bash
curl https://claude.googleapis.com/v1/projects/$ANTHROPIC_GOOGLE_CLOUD_PROJECT/locations/global/workspaces/$ANTHROPIC_GOOGLE_CLOUD_WORKSPACE_ID/invoke/v1/environments/$ENVIRONMENT_ID/work/$WORK_ID/ack \
    -X POST \
    -H 'Content-Length: 0' \
    -H 'anthropic-version: 2026-10-21' \
    -H 'anthropic-beta: managed-agents-2026-04-01' \
    -H "Authorization: Bearer $(gcloud auth application-default print-access-token)"
```

The location segment is `global`, and the endpoint's path follows `/invoke`. This example also sends `Content-Length: 0` with the version and beta headers. Acknowledging moves the work item from `queued` to `starting`. You do not need to call it directly, because the pre-built environment worker in the SDKs and CLI does so automatically.